A team lead asks what the state-by-state Medicaid manual collection should have produced when it ends, and how the documents themselves get onto disk. For the fraud-detection skill in Anthropic's healthcare plugin (repository anthropics/healthcare), `state-policy/CRAWL.md` states the output target: 51 `<state>.json` configs plus a filled `STATES.md` checklist. The crawl records links only. After it, `fetch-reference.js` gets one `state-policy` handler that reads `state-policy/*.json` and fetches each `docs[].url` to this path:

```
data-cache/reference/<q>/policy/<state>/<slug>.{pdf,txt}
```

A single handler covers every state, and the fetched documents are stored as `.pdf` and `.txt` files in a folder for their state.